**Is there a create method for MCP tasks in SEP-1686? I can't find one.**

SEP-1686, created 2025-10-20 and recording the experimental tasks feature of the `2025-11-25` MCP specification, creates tasks through metadata on an ordinary request. The requestor puts the `modelcontextprotocol.io/task` key in `params._meta` and gives it a `taskId`. It MAY also add `keepAlive`, which states how long after completion it would like the results retained.

```json
{
  "jsonrpc": "2.0",
  "id": 1,
  "method": "some_method",
  "params": {
    "_meta": {
      "modelcontextprotocol.io/task": {
        "taskId": "786512e2-9e0d-44bd-8f29-789f320fe840",
        "keepAlive": 60000
      }
    }
  }
}
```

Here `some_method` stands in for the request being wrapped. Check the current specification before implementing, since later changes are not reflected in SEP-1686.